Uploaded or non-GitHub code is one reason a shared Claude Code session link stops opening. It matters when the link requires repository access, meaning recipients must have access to the session's private repositories through their connected GitHub account. If the session's code was uploaded, or lives on a Git host such as GitLab or Bitbucket, that link won't open. Sharing from a session whose repository is on github.com and wasn't uploaded resolves it.